**Q: A customer just asked me when I can fit her in. Is there something in the MakeBox appointment plugin that digs up my open slots so I can send her options?**

Yes, that is the job of `find-free-times`, one of the skills in the Appointment Booking for GoHighLevel plugin in the Claude marketplace. It finds free appointment times in a GoHighLevel calendar and turns them into an offer for a customer. Its description says to use it when someone asks "when am I free" or asks about open slots, availability or the next opening. Making the booking itself belongs to a different skill in the plugin, `book-appointment`, which acts after approval.